**Why a clone, install, or workflow on a Mac fails with `Operation not permitted`**

When Claude Science (beta) code on a Mac stops with `Operation not permitted`, a blocked file name may be the reason. Some file names used by Mac apps are off limits to the code, a restriction meant to help protect the Mac, and a clone, install, or workflow that needs one of them can fail. The block comes from the sandbox that code runs in when you use **Run directly on this Mac** or remote control.